**One misconfiguration, two outcomes**

A scheduled or manually run deployment in Claude Managed Agents (beta) can start its session normally and still get no content from one of the agent's sites. The same configuration is rejected with a 400 error when an application creates the session directly, or introduces the site through a session update. For example, an enabled `web_fetch` names `docs.example.com` while the `limited` environment permits only `help.example.com`. The cause is an `allowed_domains` entry that falls outside `allowed_hosts`.